Setting one variable, such as `NODE_ENV=production`, for the later shell commands of a Claude Code session is a matter of adding an `export` line from a SessionStart hook. Other hooks may have stored their own variables in the same file, and the append operator `>>` keeps those entries intact. The destination is the file path found in `CLAUDE_ENV_FILE`, which is not provided to hooks that run in PowerShell.

```bash
if [ -n "$CLAUDE_ENV_FILE" ]; then echo 'export NODE_ENV=production' >> "$CLAUDE_ENV_FILE"; fi
```